A fitness app's answer about leg training cited sources that surprised Hannah, the developer on call. She wants to know which words Claude actually sent out when it went looking online, and so far she has been guessing from the final answer.

The response from the Claude API already holds this information. When Claude uses its built-in web search tool, the response includes a `ServerToolUseBlock`, which shows the exact search query Claude used. For a question about leg training, that block might show a query such as "best exercises building leg muscle strength scientific research". Hannah reads the `ServerToolUseBlock` to see precisely what Claude searched for, then checks the `WebSearchToolResultBlock`, which contains the search results. Using the tool requires that the organization has enabled Web Search in the settings console at https://platform.claude.com/settings/capabilities.